**How can my code find out when an agent shows up in a Zoom cobrowse session, or when the session begins and finishes?**

Register handlers with `cobrowse.on(eventName, callback)`, where `cobrowse` is your `ZoomCobrowse` instance from the Zoom Cobrowse SDK. The features reference in the partner-built Zoom plugin for Claude shows three session events:

```javascript
cobrowse.on('sessionStarted', (session) => {
  console.log('Session started:', session.pin);
});

cobrowse.on('agentJoined', (agent) => {
  console.log('Agent joined:', agent.name);
});

cobrowse.on('sessionEnded', () => {
  console.log('Session ended');
});
```

For `sessionStarted`, the callback receives a session object that exposes the PIN as `session.pin`. The `agentJoined` callback gets an agent object, whose name is available as `agent.name`. The handler shown for `sessionEnded` takes no argument.